**The `/plugin` Errors tab and same-named plugins in Claude Code**

The **Errors** tab of the `/plugin` command reports which copy holds the name, meaning which one runs its hooks, when two enabled plugins from different marketplaces share a manifest name. Run `/plugin` in your Claude Code session and open that tab. The copy whose hooks were left out has a note that names the copy holding the name, and its details show the same note. Claude Code v2.1.296 or later is required for the note.